**CLI and Rust SDK: no runner, no client-side compaction**

The Claude Platform CLI and the Rust SDK share a gap: the CLI includes no `tool_runner` helper, and Rust has no tool runner. Client-side compaction, the beta feature in which that helper replaces history with a summary, is therefore unavailable in both. For the CLI the alternative is server-side compaction, handled on Anthropic's servers without SDK-side integration. For Rust it is server-side compaction at a token threshold.